# Troubleshooting: spawn and file errors in the Claude Agent SDK (TypeScript)

The Claude Agent SDK starts Claude Code as a subprocess when you run an agent with `query()`. Three common problems in the TypeScript Hello World demo trace back to the options passed to that function. Match the symptom first, because two of them mention ENOENT and have different fixes.

## "Failed to spawn Claude Code process: spawn node ENOENT"

Look at the `executable` option, which identifies the Node.js binary used to start the subprocess. The fix is to set it to `node`:

```typescript
options: {
  executable: "node",
  // ... other options
}
```

For background, `"node"` is also the option's default value, and `process.execPath` is the value to give when you want the runtime that is currently running your program.

## "ENOENT" errors on spawn

Check the `cwd` option. It sets the working directory that the agent runs in, and that directory must be there before the agent starts. The Hello World demo uses a directory called `agent`, so the repair is one command:

```bash
mkdir -p agent
```

If your `cwd` points somewhere else, create that path instead.

## Permission errors on file operations

Two settings deserve inspection when the agent starts normally and then cannot perform a file operation.

1. **The hooks configuration.** Hooks are functions that intercept tool use, and one of them may be denying the call.
2. **The `allowedTools` option.** Confirm that the array includes the tools the job requires. An agent asked to create a file, for instance, should have `Write` among them.